**Q: I'm moving from `anthropic` 0.x to v1 in Python and I noticed `httpx_aiohttp` isn't in my environment after installing the aiohttp extra. Did aiohttp support get dropped?**

No, aiohttp support is still there. In v1 of the Anthropic Python SDK, installing the extra and passing the aiohttp-backed HTTP client both work as they did in 0.x:

```sh
pip install anthropic[aiohttp]
```

You then pass `http_client=DefaultAioHttpClient()` when you construct the client, exactly as before. The difference is in packaging. The `aiohttp` extra no longer installs `httpx_aiohttp` as a separate package, because that code now ships inside the SDK itself. Its absence from your installed packages is expected after the upgrade, and your `DefaultAioHttpClient` code needs no edits.